**Once the vote on our new MCP Working Group passes, the approval is permanent, right?**

It isn't. SEP-1302, the Model Context Protocol governance proposal created on 2025-08-05 (Final, kept as a historical record), says the approval can be reversed at any time, for example after more input comes in. Core and lead maintainers can also veto.

The approval itself works like this: after the creation template is posted in #wg-ig-group-creation on Discord, a community moderator reviews it and calls for a vote in #community-moderators, which is a private channel. If a majority of members vote in favor over a 72-hour period, creation of the Working Group is approved.